By gluing together the project, region, ring and key names by hand, the developer of a Claude-based earthquake-drill quiz maker produced a long path with a typo somewhere in it. Google Cloud can print the right string instead.

When a Google Cloud KMS key is added in Claude for customer-managed encryption keys (CMEK), Claude needs the key's full resource name. This gcloud command returns it:

```bash
gcloud kms keys describe <your-key-name> \
  --project=<your-project-id> \
  --location=<region> \
  --keyring=<your-keyring-name> \
  --format="value(name)"
```

The output has this shape:

```text
projects/<your-project-id>/locations/<region>/keyRings/<your-keyring-name>/cryptoKeys/<your-key-name>
```

The short key name alone is not what Claude asks for, so the developer passes along the whole line to whoever adds the key. In the Google Cloud console, **Copy resource name** in the key's **Actions** menu on the key ring details page supplies the same value.